A client that computes proofs locally for the Access Transparency transparency log (beta, Anthropic's Compliance API) has to parse what the log serves: checkpoints, which are signed statements over the Merkle tree hash, as well as tiles and entry bundles. These wire formats come from a pair of C2SP specifications, so reading only one of them leaves the picture incomplete. The log follows C2SP tlog-tiles (https://c2sp.org/tlog-tiles), and the other half of the pair is C2SP signed note (https://c2sp.org/signed-note).